A platform engineer named Tomasz wants a script to answer Claude Code's approval prompts for his team. His teammates have also written rules that forbid certain commands outright, and he wonders whether his script could wave those commands through, by accident or on purpose.

In Claude Code, this script is a `PermissionRequest` hook, which runs when Claude Code is about to ask for permission to use a tool. It answers through the `behavior` field of a `decision` object: `"allow"` grants the permission and `"deny"` denies it.

An `"allow"` has a limit. The hook can't approve what a deny rule refuses, so the forbidden commands stay forbidden. The exception is a mod, a plugin that registers hooks as JavaScript functions Claude Code calls in its own process. A mod can override the rule. Without such an override, Tomasz's script can't get past his teammates' deny rules.